The meeting password field has two spellings across the Zoom Meeting SDK web examples in the Zoom plugin's Embed Meetings guide. Code that awaits the join and writes `password` in all lowercase is using Component View's `client.join()`. Code that writes `passWord` and hands over `success` and `error` callbacks is using `ZoomMtg.join()` from Client View, the full-page mode. The Component View form looks like this:

```javascript
await client.join({
  sdkKey: SDK_KEY,
  signature: signature,
  meetingNumber: '123456789',
  password: 'password',
  userName: 'John Doe',
  userEmail: 'john@example.com'
});
```